An accounts payable clerk at an architecture studio sees a colleague's email address on an invoice thread and needs to find that person's record in the company's finance system. The studio uses Brex, and the Brex integration for Claude, listed in the Claude marketplace, offers four tools for looking up users:

```
get_user_by_id
get_user_myself
list_users
list_users_by_name_or_email
```

Since she has an email address, `list_users_by_name_or_email` is the one whose name fits her case, and it would also fit if she had only a name. With an ID in hand, `get_user_by_id` would be the match. `list_users` points to a listing of users, and `get_user_myself` to the current user. These four make up the user lookup group among the integration's ten tools.